Hobby genealogists upload scans of handwritten letters along with typed family notes, and a developer wants Claude Opus 4.5 to turn the collection into a written family history. He needs to know how much fits and whether the scans can go in directly.

Claude Opus 4.5 takes both text and images as input, so scans can be sent alongside the notes; what comes back is text only. Its context window, the amount of material one request can hold, is 200K tokens, or roughly 150k words. A single response on the synchronous Messages API can run up to 64K tokens. Collections or histories larger than those limits won't fit in one call. The model is deprecated and retires January 22, 2027, and its recommended replacement, Claude Opus 5.6, has a 1M context and 128K max output.